Three Claude Agent SDK configurations begin a session with one item of Claude Code's git context already missing. The first leaves `systemPrompt` unset and so uses the minimal default prompt, the second passes a custom `systemPrompt`, and the third runs a custom main-thread agent with a prompt of its own. The built-in commit and pull request instructions are a separate matter, since they are part of the Bash tool's description. What these sessions start without is the git status snapshot.